**Experienced Ruby dev here. I pass an open `IO` to `anthropic.files.upload`, and I'm counting on the client's usual retries to cover flaky connections. Any catch?**

There is one: those retries won't happen. The Anthropic Ruby SDK accepts a raw `IO` descriptor for a file upload, but doing so disables retries. The library can't determine whether the descriptor is a file or a pipe, and a pipe cannot be rewound.

If the data is a file on disk, pass a `Pathname` in place of the descriptor. That also sends the file name and avoids paging a large file into memory:

```ruby
require "pathname"
anthropic = Anthropic::Client.new
file_metadata = anthropic.files.upload(file: Pathname("/path/to/file"))
```

Raw contents and `StringIO` are other accepted inputs.